**Pairing `httpProxyPort` with `socksProxyPort`**

`sandbox.network.httpProxyPort` points the Claude Code sandbox at your own HTTP proxy. If that proxy should also carry SOCKS traffic, set `sandbox.network.socksProxyPort` alongside it. Without the second key, sandboxed commands can use Claude Code's built-in proxy for SOCKS traffic. On a network that requires a corporate proxy, configure your proxy so that it forwards to the corporate one.

```json
{
  "sandbox": {
    "network": {
      "httpProxyPort": 8080,
      "socksProxyPort": 8081
    }
  }
}
```